Any endpoint whose secret is part of the URL path is incompatible with vaults in Claude Managed Agents (beta), since the real value is substituted only into request headers and bodies. The remedy is to authenticate through a header. Consider an agent that should report a finished job to a Slack channel: an incoming-webhook URL is a path-secret endpoint and cannot be stored for substitution. The agent should send a bot token in `Authorization` and call `chat.postMessage`.